A developer has deployed an invoice-parsing service on an Azure VM and wired it to call Claude without a stored API key. Before sending real invoices, she wants proof that the keyless login works.

Her setup uses Workload Identity Federation (WIF) with Microsoft Entra ID: the workload presents an Entra-issued JSON Web Token and receives a short-lived Anthropic access token. The check is to run the exchange from the Azure resource itself. The Entra token goes to the Claude API's `POST /v1/oauth/token` endpoint, and a successful exchange has three visible signs:

- The HTTP status is `200`.
- The `access_token` value starts with `sk-ant-oat01-`.
- The response includes `expires_in`, measured in seconds.

The service then calls Claude with that access token. If she instead sees a `401` `authentication_error` with the message `Authentication failed`, the exchange was denied.